Two organizations sit behind a software vendor's help-desk product: one that its own employees use for internal tools, and one that carries the requests of the businesses that buy the product. The vendor passes Anthropic's bring-your-own-storage and do-your-own-review protections on to those buyers. An architect wonders whether one set of notes on logging Anthropic staff access describes both organizations.

It doesn't. Those protections are Enterprise Frontier Safeguards (EFS), and the log is Access Transparency. When a company offers EFS to its own customers, different Access Transparency rules apply, whether it uses Claude Platform, Claude Models on Google Cloud (Anthropic managed) or Claude Platform on AWS.

The different rules are limited to the organization that carries the customers' traffic. The architect should document that organization separately and not apply its rules to the internal one.